**Two steps for retiring a session that ran workflows**

Retiring a Claude Managed Agents session (beta) safely takes two steps when its agent has started dynamic workflow runs, the jobs it splits across threads.

1. Get every run closed. Send a `user.message` asking the agent to stop its runs, or let them finish. Letting them finish is unreliable for a paused run, which might never end without help.
2. Issue the archive or delete once the session's status is `idle`.

The signal that step 1 is complete for a given run is its `workflow_run.status_ended` event.